**Q: Why doesn't the `anthropic` Python package just list httpx-aiohttp as a dependency?**

The reason is the SDK's `aiohttp` extra, its optional install set for aiohttp support. The Anthropic SDK for Python vendors the httpx-aiohttp code, meaning that it keeps a copy in its own repository rather than depending on the package, so that the `aiohttp` extra resolves from any package index. That is the rationale given in the NOTICE.md in `src/anthropic/_vendor/httpx_aiohttp/`. The copy is the `httpx2` variant of httpx-aiohttp 0.2.0, and it provides the aiohttp-backed transport behind the SDK's `DefaultAioHttpClient`.